Claude in Chrome, Anthropic's browser extension, still asks the user before certain irreversible or costly actions, like making a purchase or sharing personal data. This sits alongside a separate check that reviews consequential actions against the user's original request. Anthropic says that these measures meaningfully reduce the risk of an AI agent acting in a browser, chiefly prompt injection through instructions hidden in web content, but cannot eliminate it.